# Questions and Answers on Decision Tree Navigation

**Where does Decision Tree Navigation come from?**
It is Skill 5 within the scientific-problem-selection skill of Anthropic's bio-research plugin, found in the anthropics/knowledge-work-plugins repository on GitHub. Its nickname is "The Altitude Dance".

**What does it teach?**
Researchers learn to shift fluidly between execution and strategic evaluation. The reasoning is that projects seldom proceed linearly and require frequent course correction.

**What are the altitudes?**
There are four. Level 1, Ground Level, covers doing the work, troubleshooting and optimizing. Level 2, Strategic Altitude, is critical thinking about what was learned and what to do next. Level 3, Field Altitude, asks how the work fits into the broader landscape. Level 4, Career Altitude, asks whether the project is the right use of the researcher's finite time.

**How is a project's decision tree mapped?**
Mapping is Phase 1 of the workflow, and it identifies four elements. The first is the initial plan, meaning the intended path. Branch points are the second, marking where alternative paths might emerge. Third are the decision criteria that determine which branch to take, and the fourth is any new information that could change the landscape.

**What does the skill produce?**
The output is a Decision Tree Map. It contains a visual map of the decision points in the project, an update frequency schedule, the criteria for each branch point and a protocol for getting unstuck.